**Q: We embed meetings with the Zoom Meeting SDK, and I'd like to hide the passcode, the meeting info and the invite URL. How should I go about it?**

Start by separating what the SDK supports through official flags and APIs from what it does not. That is the advice of the Zoom plugin's Meeting SDK forum-questions reference in Anthropic's knowledge-work-plugins repository. When the real goal is not leaking the passcode, the reference says the most reliable approach is usually a combination of steps. Use meeting settings that reduce exposure, and avoid displaying the passcode in your own UI. Don't log it client-side. If you control the invite surface, as in Component View (the npm-based web integration), don't render the invite UI.